An HR coordinator at a restaurant group, who is not a lawyer, wants a green light on an offer to a regional chef. The hiring-review skill in Anthropic's employment-legal plugin (repository anthropics/claude-for-legal) stops at a consequential-action gate first. Before producing a "Clear to send" recommendation or a final offer letter for signature, Claude is told to read `## Who's using this` in `~/.claude/plugins/config/claude-for-legal/employment-legal/CLAUDE.md`.

If the Role there is Non-lawyer, Claude is to ask whether the offer has been reviewed with an attorney, and it must not produce "Clear to send" without an explicit yes. The skill's reason is that the letter is a contract, and restrictive covenants, classification and jurisdiction-specific terms are difficult to reset once sent. The coordinator can still receive a marked draft flagged for attorney review, which the skill permits.